Suppose a billing account in Claude for government has 100 seats in its pool for one seat tier, and one organization already holds 60. Giving a second organization on that account 50 would bring the combined total to 110, which exceeds the pool. A tenant administrator who tries this on the tenant admin portal's Seats page has the save rejected.